Claude Opus 5 (`claude-opus-5`) is unable to read thinking blocks written by Claude Fable 5.2 (`claude-fable-5-2`). If a conversation moves to Claude Opus 5, the Claude API strips those blocks out before the model receives the request, does not bill for them, and lets the request succeed. The later turns simply proceed without Claude Fable 5.2's reasoning. The opposite move loses nothing: Claude Fable 5.2 reads Claude Opus 5's blocks and keeps the reasoning from earlier turns.